Sending a full catalog and loading a full catalog are separate matters in the Claude API. With the tool search tool, available on Claude 4.5 and later models, an application supplies every definition in `tools` and then chooses which ones wait until Claude finds them. Deferring everything is not allowed, so one or more entries must load up front; usually the search tool fills that role. The marker for the tools that wait is `defer_loading`, written here in Python:

```python
tools=[
    {"type": "tool_search_tool_bm25_20251119", "name": "tool_search_tool_bm25"},
    {
        "name": "search_files",
        "description": "Search through files in the workspace",
        "input_schema": {
            "type": "object",
            "properties": {"query": {"type": "string"}},
            "required": ["query"],
        },
        "defer_loading": True,
    },
]
```